**I deleted the Claude app, so my subscription is canceled, right?**

*I was on a paid Claude plan and decided to stop using it. I uninstalled the app from my Android phone yesterday and figured that took care of the subscription too. Is there anything else to do?*

Yes, you still need to cancel. Uninstalling Claude for Android removes the app from your device, but an active paid subscription is not automatically canceled when you do that. If you want your Pro, Max, or Ultra subscription to end, cancel it separately by following the instructions titled "Cancel your Pro, Max, or Ultra subscription on Claude for Android," found at https://support.claude.com/en/articles/8325617-cancel-your-pro-or-max-subscription#h_916bc20742.